**Q: I swapped `claude-opus-5-6` for `claude-fable-5-2` and changed nothing else in the request. Is that an apples-to-apples comparison?**

Not if the request leaves the effort parameter out, because the two models have different defaults on the Claude API. Claude Fable 5.2 defaults to `high`, while Claude Opus 5.6 defaults to `medium`. Claude Sonnet 5.6 and Claude Haiku 5.5 also default to `medium`, so Fable 5.2 is the only exception among the four latest models.

Effort steers how much a model thinks under adaptive thinking, so your swap changed both the model and the effort level. To use any level other than a model's default, you must set effort explicitly. Setting the same value in both requests removes that difference from your test.